**How many ways are there to structure Enterprise Frontier Safeguards for a SaaS product built on Claude?**

Three. Enterprise Frontier Safeguards (EFS) for customer traffic, which is in beta and needs Anthropic's approval, branches on who holds the key and the bucket that receives safety data, and on whether your offering is promptable, meaning that end users send open-ended prompts and get open-ended output. The paths are:

1. You hold the key and bucket, and the offering is promptable.
2. You hold them, and the offering is non-promptable.
3. The customer holds them, with either kind of offering.

None of the three lets you skip the groundwork. Each starts with the same one-time organization setup, in which you accept the terms, connect your bucket, and create your workspaces.